Reading the raw event stream of an observatory's image-processing agent, a developer sees the run stop at a dependency install. She wants to know why it stopped and which identifier to send back.

The Claude Managed Agents (beta) event answers both questions:

```json
{
  "type": "agent.tool_use",
  "id": "sevt_01def...",
  "name": "bash",
  "input": {"command": "pip install -r requirements.txt"},
  "evaluated_permission": "ask",
  "evaluation": {"type": "always_ask"},
  "processed_at": "2026-03-25T14:01:45Z"
}
```

`name` and `input` show a `bash` call and its command. `evaluated_permission` is the outcome of the permission check, and `"ask"` means the call is paused for approval. `evaluation.type` names the policy behind that outcome, here `always_ask`, under which each call waits. To release or refuse the command, she sends a `user.tool_confirmation` event with the event's `id` as `tool_use_id` and `result` set to `"allow"` or `"deny"`.